**`server.registerPrompt` and `@mcp.prompt`**

`server.registerPrompt` registers a prompt, a parameterized message template, in the Model Context Protocol (MCP) TypeScript SDK. It takes a name, an object with `title`, `description` and `argsSchema`, and a handler that returns `messages`. Fields in `argsSchema` use `z.string()` or `z.string().optional()`. The `build-mcp-server` skill's reference shows:

```typescript
server.registerPrompt(
  "summarize",
  {
    title: "Summarize document",
    description: "Generate a concise summary of the given text",
    argsSchema: { text: z.string(), max_words: z.string().optional() },
  },
  ({ text, max_words }) => ({
    messages: [{
      role: "user",
      content: { type: "text", text: `Summarize in ${max_words ?? "100"} words:\n\n${text}` },
    }],
  }),
);
```

The fastmcp counterpart in Python is a function decorated with `@mcp.prompt` that returns the message string.